Weaker results from Claude on questions about a huge document can come from the sheer amount of text in the prompt. If a whole financial report is included for a question about one topic, Claude has to sift through everything else as well, and its effectiveness drops. This degradation on extremely long prompts is a drawback of the include-everything approach, and it motivates the alternative of sending only relevant chunks, known as Retrieval Augmented Generation (RAG).